The `iss` claim on a JWT-SVID (a SPIFFE workload's signed identity token) must equal the `issuer_url` registered on the federation issuer in Anthropic's Workload Identity Federation. For `discovery` mode, where Anthropic reads an OIDC discovery document, the value is the discovery endpoint's public URL. SPIRE sets the claim from `jwt_issuer` in the server configuration, shown here in part:

```text
server {
    jwt_issuer = "https://oidc-discovery.prod.example.com"
    # ...
}
```

With this setting, the `issuer_url` to register for Claude API federation is `https://oidc-discovery.prod.example.com`.